The `/kb-article` skill in Anthropic's customer-support plugin works through four steps when it writes a knowledge base article. Step 1 is "Understand the Source Material", meaning the issue, ticket or topic supplied by the user. Step 2 is "Draft the Article". In step 3, "Generate the Article", the draft is presented with its metadata. Step 4, "Offer Next Steps", closes the workflow.